Of 505 billed output tokens, 163 went to reasoning in the Claude API response below. The two numbers sit at different depths of the JSON:

```json
{"usage": {"input_tokens": 64, "output_tokens": 505, "output_tokens_details": {"thinking_tokens": 163}}}
```

Code that parses the total reads `usage.output_tokens`, and code that wants the portion Claude spent thinking goes down to `usage.output_tokens_details.thinking_tokens`. A client reading a stream has to wait for the final `message_delta` event, the only event that delivers `output_tokens_details`.